A warehouse robotics firm runs a bot that turns fault logs into repair tickets with Claude. The bot's author is changing employers, and her manager plans to keep her account in the Claude Console organization indefinitely so that the bot stays alive.

That workaround is unnecessary when the bot uses a service account key. A service account (ID `svac_...`) is a non-human identity that such keys act as. The key continues to work even if the user who created it is removed from the organization, so she can be offboarded normally.

What ends the key is archiving its service account. The manager should leave that account unarchived while the bot is needed, and can archive it when the bot is retired. The Admin API has endpoints for creating and managing service accounts, and they accept only an access token with the `org:admin` scope.